**Forgetting the token on a half-finished turn**

Say a developer sends Claude a conversation whose final content is an incomplete `thinking` block, with Resumable Messages (beta) enabled, and omits the resumption token. The API rejects it. A conversation ending in a server tool call or a server tool result is rejected as well, and so is a tokenless message-thread continue request from a paused response with empty `messages`. Adding the token solves the problem, and a developer who has no token continues the turn without one. The 400 error carries the code `resumption_token_required`.